When a unit's scanned pages already sit together in a folder on a computer, Claude can read them from there. That option depends on using the Claude desktop app, which lets a project be pointed at the folder. The other route is dragging the pages in so that they become part of the project's files. Either method gives a Claude project the pages it works from.